# Decision guide: choosing a Claude Code setup on Google Cloud

**Who manages the Claude service you use?** If Google does, you are on Google Cloud's Agent Platform (formerly Vertex AI), which has a separate Claude Code setup. If Anthropic does, you are on Claude Models on Google Cloud (Anthropic managed): the Claude API reached through your Google Cloud project, with Google Cloud credentials, IAM and Marketplace billing. The remaining questions concern the Anthropic-managed offering, which needs Claude Code v2.1.307 or later.

**Claude Code or the Claude Desktop app?** Claude Code connects after a Google Cloud sign-in plus three environment variables: `CLAUDE_CODE_USE_ANTHROPIC_GOOGLE_CLOUD`, `ANTHROPIC_GOOGLE_CLOUD_PROJECT` and `ANTHROPIC_GOOGLE_CLOUD_WORKSPACE_ID`. The **Code** tab of Claude Desktop is configured through its own setup.

**One person or a team?** An individual keeps the three variables in the `env` block of `~/.claude/settings.json`. For a team, that `env` block goes in a managed settings file on every developer's machine. Each developer is granted `roles/claude.user` on the project and runs `gcloud auth application-default login` locally.

**Direct connection or LLM gateway?** By default Claude Code assembles its base URL from the project, location and workspace ID. To use a gateway, put its address in the optional `ANTHROPIC_GOOGLE_CLOUD_BASE_URL`, which replaces that URL. The API path, for example `/v1/messages`, is appended by Claude Code.

**Who supplies the Google credentials?** Where the gateway attaches them itself, set the optional `CLAUDE_CODE_SKIP_ANTHROPIC_GOOGLE_CLOUD_AUTH` to `1` so that no Google access token is sent by Claude Code.